`document`, `image` and `container_upload` are the three content block types in which a Claude Messages API request can name a file uploaded through the Files API. Each block carries the file's `file_id`, the identifier returned at upload. A `document` block that refers to an uploaded file looks like this:

```json
{
  "type": "document",
  "source": {
    "type": "file",
    "file_id": "file_011CNha8iCJcU1wXNR6q4V8w"
  }
}
```